**How to register a telemetry destination on each platform**

A telemetry destination tells the Claude API where to deliver an organization's OpenTelemetry spans. The beta create call takes the same JSON body on three platforms, while the URL and the authentication differ. Each request below sets `workspaces.type` to `"all"`, which covers every workspace of the organization (the default one, archived ones and ones created later) without a workspace list.

**Claude API.** Send the API key as a bearer token.

```bash
curl https://api.anthropic.com/v1/organizations/telemetry_destinations \
    -H 'Content-Type: application/json' \
    -H 'anthropic-version: 2026-10-21' \
    -H "Authorization: Bearer $ANTHROPIC_API_KEY" \
    -d '{"endpoint_url": "https://gateway.example.com", "workspaces": {"type": "all"}}'
```

**Claude Platform on AWS.** Sign the request with curl's `--aws-sigv4` and `--user` options, and add the `x-amz-security-token` and `anthropic-workspace-id` headers.

```bash
curl https://aws-external-anthropic.$AWS_REGION.api.aws/v1/organizations/telemetry_destinations \
    -H 'Content-Type: application/json' \
    -H 'anthropic-version: 2026-10-21' \
    --aws-sigv4 "aws:amz:$AWS_REGION:aws-external-anthropic" \
    --user "$AWS_ACCESS_KEY_ID:$AWS_SECRET_ACCESS_KEY" \
    -H "x-amz-security-token: $AWS_SESSION_TOKEN" \
    -H "anthropic-workspace-id: $ANTHROPIC_AWS_WORKSPACE_ID" \
    -d '{"endpoint_url": "https://gateway.example.com", "workspaces": {"type": "all"}}'
```

**Google Cloud (Anthropic managed).** The URL contains the Google Cloud project, and the bearer token comes from `gcloud`.

```bash
curl https://claude.googleapis.com/v1/projects/$ANTHROPIC_GOOGLE_CLOUD_PROJECT/locations/global/claudeOrganization/invoke/v1/organizations/telemetry_destinations \
    -H 'Content-Type: application/json' \
    -H 'anthropic-version: 2026-10-21' \
    -H "Authorization: Bearer $(gcloud auth application-default print-access-token)" \
    -d '{"endpoint_url": "https://gateway.example.com", "workspaces": {"type": "all"}}'
```

All three requests carry `anthropic-version: 2026-10-21` and end in the path `/v1/organizations/telemetry_destinations`. Replace `https://gateway.example.com` with the base URL of your collector's OTLP/HTTP endpoint, and leave off `/v1/traces`, which the API appends on delivery. A new destination starts in state `enabled`, and an organization can hold at most 10 destinations, counting disabled ones.